A headcount of 779,000 people is cited by one of the Global Premier service partners on the Claude Marketplace. By its own description, the firm is a global leader in professional services, working worldwide across strategy, consulting, technology and operations to help enterprises reinvent themselves using AI, cloud and digital technologies. That firm is Accenture.